# Case Walkthrough: A Failed Token Step in the Claude Security GitHub Action

A team adds Anthropic's Claude Security GitHub Action to a repository, and the first run fails. The investigation proceeds in this order.

**First,** the team checks the error annotations, the job summary and the log of the failed step. The failed step is "Get the Claude API token".

**Second,** they open the Authentication events tab in the Claude Console, where the reason for that failure is shown. The run received a 401 and the tab has no entry, which usually means a wrong rule ID. Had it shown `match_subject_prefix`, the subject pattern would have been wrong. A team on Microsoft Foundry would watch for `AADSTS70025` at `azure/login`, meaning the application lacks a federated credential; that step's log prints the subject it sent.

**Third,** a later run fails with no stated reason. In a private test repository, the only place where this or step debug logging should be done, they add a last step under `if: always()` that uploads `${{ runner.temp }}/claude-execution-output.json` as an artifact. This session record can hold a credential from the code, so they never print it and delete it afterwards.

**Finally,** a scan completes. Its report remains on the runner under `$RUNNER_TEMP/claude-security-out/reports/`. The team's later steps read those files as data and run nothing from the `$RUNNER_TEMP/claude-security-*` folders.